**Q: "Cost-plausible tier": is that a gut call, or is there arithmetic behind it?**

There is arithmetic. In a Claude model × effort cost search, a screen runs before the grid and projects what each candidate tier would cost at low effort. The projection multiplies that tier's token prices by a billing texture, meaning your workload's token-usage profile, and the texture has to be effort-matched: a low-effort profile for a low-effort cell. Tiers that survive the screen form the grid's rows, and the walk enters on the highest one.

The screen is deliberately one-sided, so a doubtful tier stays in. Write both the verdict and its basis into the pre-registration, the plan you fix before round 1.